**Tools in the testdino-runs skill**

The `testdino-runs` skill of the TestDino plugin (GitHub repository anthropics/claude-plugins-community) lists five TestDino tools in its description:

- `list_testruns`
- `get_run_details`
- `list_testcase`
- `get_testcase_details`
- `debug_testcase`

A sixth tool, `health`, is not in that list but appears in the skill's preferred flow, where it is called if `projectId` is not known. Together the tools let Claude inspect automated test results stored in TestDino.